Ten minutes is the wait between applying your setup again and resending the activate request for a Google Cloud Storage bucket used as customer-owned storage (External Storage in the Admin API, Enterprise Frontier Safeguards beta). Before retrying, carry out every `message` listed in `error.details.failed_checks`. Should one of them call for creating new External Storage, send activate for that new one instead of the original. These steps apply to the 400 error carrying the `error.details.error_code` value `storage_verification_failed`.